**Similarity results in Claude Academy's RAG example**

Claude Academy's RAG (retrieval-augmented generation) example compares one user question with two stored chunks. The question is: "I'm curious about the company. In particular, what did the software engineering dept do this year?" Its cosine similarity, a score where values near 1 mean very similar, is 0.983 with the software engineering chunk and only 0.398 with the medical research chunk. The vector database therefore returns the software engineering chunk as the better match.